**Q: I'm running a Claude Agent SDK agent in plan mode from Python and pulling the plan out with a regex, but sometimes I save an empty file. How do I stop that?**

Check the length of the match before you trust it. With `permission_mode="plan"`, the agent writes a plan without executing actions, and a regex can "succeed" on `<plan></plan>` tags that hold nothing or something trivial. The Claude Cookbook chief of staff notebook accepts tagged text only when it is longer than 200 characters and returns `None` otherwise:

```python
import re

def extract_plan_from_text(text):
    match = re.search(r'<plan>(.*?)</plan>', text, re.DOTALL)
    if match:
        extracted = match.group(1).strip()
        if len(extracted) > 200:
            return extracted
    return None
```

Earlier versions of the notebook lacked this check and could produce empty plan files when extraction matched no real content.